# Design note: history storage for a long-lived assistant

**Setting.** Our assistant runs on `claude-opus-5-6` through the Claude Messages API, with threshold compaction (beta header `compact-2026-01-12`, edit `compact_20260112`). When input reaches the trigger, the API writes a summary of the conversation and returns it as a `compaction` block. Some of our tools are async.

**Decision.** We store every message and send the full list on each request. We do no client-side trimming.

**Why the full list works.** On receiving a `compaction` block, the API ignores all content blocks that precede it. Threads that last for weeks will be compacted repeatedly, and the most recent block defines the final state of the prompt, with its summary replacing what came earlier.

**Alternative rejected.** A client may also discard compacted messages and send only the `compaction` block onward. Two cases argue against that here:

1. An async tool call can still be running at the point of the `compaction` block. With async tools, retaining the original messages is the only option that is always safe.
2. Sometimes no summary is generated. The block's `content` is then `null`, the API disregards the block, and nothing has been compacted. The original messages are still required.

**What storage doesn't preserve.** Keeping messages on our side doesn't keep earlier reasoning available to the model. Thinking blocks located before a `compaction` block aren't carried forward, which leaves the summary as the model's only record of that work. If we adopt custom `instructions`, which fully replace the default summarization prompt, they must spell out what the summary has to retain. Claude Opus 5.6 also summarizes from the visible conversation alone under custom `instructions`, so we keep the default prompt while details from thinking matter.